**Q: We haven't committed to Claude yet and are still comparing options for our product. Am I right that "Building Products on Claude Opus 4.7" is still aimed at people like us?**

You are. Anthropic addresses this on-demand webinar to two groups: people who are evaluating Claude for their product and people who are already building on it. A team still weighing the decision falls into the first group. According to Anthropic's description, the session delivers "concrete, practitioner-level insights" from two teams, Solve Intelligence and Blitzy, whose people have worked deeply with Claude in production. That means the speakers from those companies describe their own experience of running Claude inside a product, including the challenges they navigated along the way.